Priya, a freelance travel writer, pays for the Max plan on her individual Claude account. Some time ago she heard that people on a different plan could have a public page of their own on claude.ai, and she assumed it was closed to her. She wonders whether that has changed.

It has. On December 15, 2026, Anthropic announced in the Claude changelog that Claude profiles and usernames had become available on Max plans as well as on Ultra plans, so Max subscribers could set up their own profile. The feature is in beta. Priya's Max plan therefore includes it: she can pick a unique @name and share her artifacts on her profile. She starts by selecting her name or initials at the bottom left of claude.ai, then selecting Create Claude profile.